The term "remote MCP server" refers, on the Claude API, to a server that an outside company has put into service and that offers its services and tools over the MCP protocol. Several companies have deployed such servers. A developer reaches one by using the Anthropic MCP connector API, which links Claude to it. These servers are third-party services, so Anthropic does not own, operate or endorse them.